A regional planner in Ohio keeps getting questions that are really about places: where certain kinds of land sit, what surrounds them, how they are used. She already works in Claude and wants answers she can see on a map and sort in rows, instead of a paragraph of prose.

MAIA, listed in the Claude marketplace on claude.com, is made for this kind of question. Its listing describes it as "the geospatial research engine," a tool that gets answers from the physical world and builds them as map and table datasets. It covers questions about places in the United States, and it is not limited to one profession; the listing says it serves any field. Her planning questions concern U.S. locations, so they fall within its scope. To use it from Claude, she opens the MAIA listing and chooses "Add to Claude."